Finding savings in a Claude agent starts with seeing where its tokens go, and tracking token consumption over time points to opportunities for optimization. A developer can follow that usage in the Claude Console. If the agent turns out to resend the same context many times, the Claude API feature that cuts the cost of that repetition is prompt caching.